**What does a good response look like when the Compliance API is on? I want a fixture for my tests.**

For an organization with the Compliance API enabled, the Claude API's `GET /v1/organizations/compliance_settings` endpoint answers with HTTP 200 and this body:

```json
{
  "state": {
    "type": "enabled"
  },
  "type": "compliance_settings"
}
```

The outer `type` identifies the object as Compliance Settings, the single per-organization resource that reports Compliance API status. The inner `state.type` carries the status. The other possible `state` is `{"type": "disabled"}`, which is worth a second fixture so that your tests cover both values.